A freelance consultant wants a second opinion on a client's pull request, but she worries that an automated tool might publish a verdict under her name before she has read it.

The `review-pr` slash command in the anthropics/claude-cookbooks repository puts a question ahead of posting. After presenting the review, Claude is told to use the AskUserQuestion tool to ask the user two things:

- whether they want to post the review to GitHub
- which review action to take: APPROVE, REQUEST_CHANGES or COMMENT

The final step is labeled "Post the review (if approved)", and it applies only if the user confirms. The consultant can read the result and decline, in which case the command gives no instruction to post. If she accepts, the action that she picks determines which flag goes to `gh pr review`.